`permission_policy` in the Claude Managed Agents built-in toolset (beta `managed-agents-2026-04-01`) is an object with a `type` field. It is placed inside `default_config`, the default settings of the `agent_toolset_20260401` entry. With `type` set to `auto`, a tool call can pause and wait for the developer's approval.

```json
{
  "type": "agent_toolset_20260401",
  "default_config": { "permission_policy": { "type": "auto" } }
}
```